Prompts can be evaluated with model-based grading and with code-based grading, and a developer who wants to build an evaluation framework on both approaches can learn how at Claude Academy. Both kinds of grading appear among the learning outcomes of the 8-hour course about using Claude on AWS, which is named "Claude with Amazon Bedrock".